A language-school network is replacing its per-campus credentials with one shared credential that can read the Claude Enterprise security controls of every campus. The developer writing the migration note wants to state whether the reads still appear in the activity records afterward.

They do. The Compliance API's Security posture endpoint, `GET /v1/compliance/organizations/{organization_id}/security_posture`, accepts a key for the parent organization, which can name any linked organization, or a key for a single organization, which can name only its own. A request with a parent key or with a single-organization key on Claude Enterprise records one `compliance_api_accessed` activity, provided it passes the key, scope and version checks without a query parameter. Success or failure makes no difference.

The note needs one warning: with the parent-organization key, the activity's `organization_uuid` is `null`. Any saved search that filters on that field will miss the new reads, while `url` still names the organization read.